Answering a permission prompt in Claude Code can come with a written note, and as of the week of December 14–18, 2026, this works for people using a screen reader setup. Per Anthropic's changelog, the user first picks an option in the prompt and afterwards presses the Tab key to add the note. The feature belongs to Claude Code's screen reader mode.